**Two Profiles Compared: The Student's File and the Shared Company File**

The cold-start-interview skill of the law-student plugin, part of Anthropic's claude-for-legal repository, deals with two separate profile files. One serves this plugin alone, and the other is read by the other legal plugins too.

**The student profile** reflects the skill's stated purpose. Other claude-for-legal cold-start interviews learn an organization; this one, in its words, "learns you," meaning how you study, what you avoid, and whether you want to be pushed or scaffolded. The file lives at `~/.claude/plugins/config/claude-for-legal/law-student/CLAUDE.md`. An earlier copy may remain in the old cache location, `~/.claude/plugins/cache/claude-for-legal/law-student/*/CLAUDE.md`. When that copy is populated (it has no `[PLACEHOLDER]` markers) and the config path has none, the skill copies it forward and reports what it migrated.

**The shared company profile** lives at `~/.claude/plugins/config/claude-for-legal/company-profile.md`. If it is present, the skill reads it and shows a one-line confirmation, and once the user agrees, it skips the company questions. If it is absent, the skill asks those questions and saves the answers using the template `references/company-profile-template.md`, which spares the user from repeating them in other legal plugins.

The skill draws the line between shared and per-plugin questions this way:

| Shared, not re-asked once the file exists | Kept per plugin |
|---|---|
| Practice setting, company name, industry | Playbook positions |
| What-you-sell, size, jurisdictions | Review framework |
| Regulators, risk appetite | House style |
| Escalation names | Supervision model |

The per-plugin column holds the skill's examples and is not a complete list.